An MCP connector plugin that was installed from the life sciences marketplace for Claude Code will not receive further updates from that marketplace, though its earlier versions can still be found in the git history. The reason is a change of focus: the repository now concentrates on skills and has stopped carrying MCP connector plugins. The repository in question is anthropics/life-sciences.